**Decision guide: what the short Operations page does with bad data**

The short Operations page from the morning-plant-pulse skill (Claude for Manufacturing plugin) treats data trouble differently depending on its kind.

**If a stop's duration disagrees with its timestamps,** the page is still produced and those minutes are held out. The full Operations page does the same under step 4 of the daily-production-report skill, which is why the short page's Month view always equals the full page. The conflict shows on the stop's own row and again under each table.

**If there are gaps, assumptions or mismatches to list,** they go in Data problems, a collapsed block just above the footer. It covers items waiting on a decision, other gaps, run assumptions, part-number normalizations, "Mismatched records · N", integrity flags, and checked, nothing wrong. The mismatch entry takes in classes 1–5 and 8 only.

**If a normalization touched a view,** that view must carry the Provisional label. This is checked before anything is written.

**If there is no plant profile,** the page must name the assumed zone, and a check confirms it.

**If a number on the page is not a figures row,** the check for new numbers fails. Each printed number has to be a figures row, and the page carries the row id.

The remaining checks cover draft wording, the safety label, the lockout trigger, the four-sentence cap, the decision order, and whether the Month view on the last day equals the full page's month.

**If any check fails,** there is no page at all. The skill has Claude state in its reply that the short page was not written and why.